An architect at a regional utility has heard every suggestion for the old metering application: move it, clean it up, rewrite it, buy something. He wants a single recommendation with reasons attached and a clear next action.

The last section of the `ASSESSMENT.md` that the code-modernization plugin's `modernize-assess` command produces is Recommended Modernization Pattern. The command tells Claude to choose one of six patterns: Rehost, Replatform, Refactor, Rearchitect, Rebuild or Replace.

The choice comes with a one-paragraph rationale and the command it routes to. The build commands it can name are `uplift`, `transform` and `reimagine`, depending on the kind of move. Rehost (move as is) and Replace (buy or adopt a product) change no code, so for those Claude is to say that no build command applies. The architect gets one named pattern, a paragraph defending it, and the route forward.